Prompt caching ranked first among cost levers in Anthropic's published measurements for the Claude API, on each model and each benchmark tested. At high hit rates it cut agent-loop cost several-fold. The mechanism explains the size: an agent resends its system prompt, tool definitions and all prior turns on every turn, and caching bills the already cached portion at the model's cache-read rate, a small fraction of base input. The result is directional and not a guarantee, so a project confirms the saving by measuring its own workload.